**Three paths after drafting a prompt**

The three paths after writing a prompt for Claude are the options a developer typically faces once a draft exists:

1. Test the prompt once and decide it is good enough.
2. Test it a few times and tweak it to handle a corner case or two.
3. Run it through an evaluation pipeline to score it, then iterate based on objective metrics.

For a Claude API application, the first two options are common traps. The third takes more work and cost but gives much more confidence in the prompt's reliability.